# Worked example: a starter plan for a newcomer, using Claude Academy

A colleague who has just begun using AI brings four questions. All of them can be answered from "How AI works," the Claude Academy collection that teaches how AI models work. The collection has three parts, named "Learning the basics," "Capabilities and limitations," and "Going deeper," and this plan draws on the first two.

1. *"What is it doing when it seems to think?"* Send the video "What happens when you talk to AI?", which goes through what happens under the hood during that apparent "thinking."
2. *"The reply was confident, tidy, and had citations. Is it right?"* Point to "Can you trust what AI tells you?", which takes up exactly that kind of answer and whether it deserves trust.
3. *"What does it know once I give it details?"* Recommend "What does AI know about me?". People sometimes ask AI about things they would not broadcast, such as medical questions, money worries, and emails they are nervous to send, and this item looks at what the AI actually knows when given such details.
4. *"Could the answers be biased?"* Move on to "Why does bias exist in AI models?". It explains what bias is, why it may occur, and tactics for spotting it in AI conversations.

The first three items make up the whole of "Learning the basics." The fourth belongs to "Capabilities and limitations."